**Q: Which Claude models in Microsoft Foundry let me pick Azure hosting?**

Eight models are offered under both hosting options, hosted on Azure and hosted on Anthropic. Their default deployment names are in parentheses:

- Claude Opus 5.5 (`claude-opus-5-5`)
- Claude Opus 5 (`claude-opus-5`)
- Claude Opus 4.8 (`claude-opus-4-8`)
- Claude Sonnet 5.6 (`claude-sonnet-5-6`)
- Claude Sonnet 5.5 (`claude-sonnet-5-5`)
- Claude Sonnet 5 (`claude-sonnet-5`)
- Claude Haiku 5.5 (`claude-haiku-5-5`)
- Claude Haiku 4.5 (`claude-haiku-4-5`)

Hosted on Azure means an Anthropic-operated service on Azure infrastructure, while hosted on Anthropic runs it on Anthropic infrastructure. The **Model version** setting decides which one a deployment gets. Selecting **Default settings** in the new Foundry portal configures these models as Hosted on Azure. Every other Claude model in Foundry's model table, Claude Opus 5.6 included, is hosted on Anthropic only.